**Worked example: matching the Amplitude connector's description to its tool names**

Suppose an analyst opens the Amplitude connector's listing in the Claude marketplace and wants to see which tool names echo its description. The listing says that the Amplitude MCP server, the piece that integrates AI assistants with a user's product data, lets users "search, analyze, and query charts, dashboards, experiments, feature flags, and metrics directly from your AI interface." Because the tools are listed by name alone, the analyst can match words but cannot read off each tool's exact behavior.

**Step 1: look for the objects.** Three of the five have a matching word among the seven "use" tools: dashboards in `use_amp_dashboards`, experiments in `use_amp_experiments` and feature flags in `use_amp_flags`. No tool name contains the word "metrics."

**Step 2: note the other "use" tools.** The remaining four name things that the description does not mention: `use_amp_ai_visibility`, `use_amp_notebooks`, `use_amp_skill` and `use_amplitude_ai_feedback`.

**Step 3: look for the verbs.** "Search" begins two tool names, `search_amp_data_taxonomy` and `search_amp_entities`. "Analyze" begins none.

**Step 4: find verbs that the description leaves out.** "Manage" is one of them, yet it heads three tools: `manage_amp_entities`, `manage_amp_events` and `manage_amp_properties`.

The analyst ends with a partial overlap. Dashboards, experiments, flags and searching appear in both the description and the tool names, while notebooks, events and properties appear only in the tool names.